`count_tokens` handles every Claude API request independently, which is what stateless means for this endpoint. A token difference between two versions of a text therefore takes two calls and one subtraction. This Anthropic Python SDK example compares two wordings of an instruction on `claude-opus-5-6`:

```python
from anthropic import Anthropic

client = Anthropic()
def count(text: str) -> int:
    return client.messages.count_tokens(
        model="claude-opus-5-6",
        messages=[{"role": "user", "content": text}],
    ).input_tokens

before = "Please write a short summary of the following notes."
after = "Summarize these notes."
print(count(after) - count(before))
```